Two identical tool calls can end differently on a self-hosted Claude Managed Agents server. Say a policy denies the call: one SDK worker never executes it, while another runs it the moment it arrives. The same split appears for a call that needs approval, where the first worker waits and the second doesn't. The difference is the SDK version that each worker was built on. Earlier versions execute everything on arrival, so use the latest SDK version, whose worker respects approvals and denials.